**I've worked through the four main topics in Claude Academy's "AI Capabilities and Limitations". What lessons are left?**

Two lessons remain, and both belong to the final lesson section, "Putting it all together and next steps". The first is "When Properties Collide", which comes right after "Try It Out: Steerability". The second is "Next Steps", the last of the 13 lessons in the course. That section closes out the lessons of "AI Capabilities and Limitations", although the course outline on Claude Academy continues past it with a course quiz and a completion badge.